**Claude Tag limits on DMs from members without a Claude account**

Claude Tag, the Claude app in Slack, applies three limits to one-to-one direct messages from a Slack workspace member who hasn't connected a Claude account. The time limit is 7 days, counted from the member's first DM billed to your organization. The spend limit is $50 of usage, or your **Default spend limit** when that amount is lower. The session limit is 50 sessions. Each limit is counted for each member, and reaching any one of them stops Claude from answering that member's DMs on your organization's bill.